Over a year, Hannah has collected dozens of skills in Claude Code. Some have very long descriptions, and a few come from teammates and are irrelevant to her work. She has been trimming other people's SKILL.md files by hand to keep things manageable.

Claude Code has three settings that replace the hand edits. Two of them shape the skill listing, which takes up space in the context:

- `skillListingBudgetFraction` reserves more or less context for the skill listing.
- `skillListingMaxDescChars` caps the length of each skill's description in that listing.
- `skillOverrides` hides or collapses a skill without editing its SKILL.md.

Hannah can cap the wordy descriptions, hide the skills she never uses, and leave her teammates' files untouched. All three keys work in any settings file: `~/.claude/settings.json`, `.claude/settings.json`, `.claude/settings.local.json` or managed settings.